**When the default mode is already the right one**

If your identity provider serves a standard OIDC discovery document publicly, Anthropic can find its signing keys by reading `/.well-known/openid-configuration` under the registered `issuer_url`, or under `discovery_base` when that optional field is set. Most managed providers support this lookup, including Entra ID, GitHub Actions, Cloud Run, GKE and EKS. In Claude Platform's Workload Identity Federation, the behavior corresponds to the default value of `jwks.type`, which is `discovery`:

```json
{ "type": "discovery", "discovery_base": "https://..." }
```